A developer on a freight-brokerage tool is designing a database table for the limits Anthropic has placed on carriers. Each carrier has a Claude Platform user profile, whose `enforcement_actions` field lists open restrictions and bans and is empty when none exist. One entry looks like this:

```json
{
  "type": "restriction",
  "id": "enac_011CZkZEq4TnWb7xLfRgPm2v",
  "reason": "fraud_or_abuse",
  "action": null,
  "opened_at": "2026-10-02T19:30:00Z",
  "expires_at": null
}
```

The six fields map to columns. `type` is `restriction` or `ban`, and `id` begins with `enac_`. `reason` says why Anthropic opened the action, and `opened_at` says when. `action` describes what the end customer can do to clear it and is always `null`. `expires_at` gives the time the action ends by itself, with `null` meaning it has no end date. The columns for `action` and `expires_at` both need to accept nulls.